An 80% reduction in incident triage time, weekly active usage of 50% across engineering teams, and 1M+ lines of AI-suggested code within 30 days: these are the figures Anthropic published on October 28, 2025 for one company's use of Claude Code, its agentic coding tool for the command line. The company is Ramp, and the numbers appear in the article "Fix software bugs faster with Claude" as evidence of faster incident resolution.